A wealth manager's peer comparison started with three companies and a few columns. Colleagues keep proposing additions, and she needs a rule for deciding which ones to accept.

In Anthropic's financial-services GitHub repository, the comps-analysis skill teaches Claude to build comparable company analyses, and it says to add complexity to the basic template only when needed. It names four cases. Both quarterly and LTM (last twelve months) figures belong in the sheet if seasonality matters. Free cash flow (FCF) metrics are added if cash generation is the key story. Industry-specific metrics, such as Rule of 40 for SaaS companies, are included where they are needed. More statistics rows are added when the set has more than 5 companies.

With three companies, she needs no extra statistics rows. This restraint matches one of the skill's stated principles: "5-10 metrics that matter beat 20 that don't".